The file store of a self-hosted Claude Managed Agents server is the bucket or, for servers on one host, the directory that holds the contents of Files API files. Each file stays in the store where it was first saved. An operator who changes stores should therefore keep the earlier one. The Files API is in preview on self-hosted servers.